A contributor testing the Claude Security plugin for Claude Code puts a two-paragraph explanation into a fix's summary, then sees it come out as one long line at the top of the patch file. She suspects a bug.

The behaviour is intended. In `patches.json`, the fix job's working record, `title`, `summary`, `tests_run` and each claim's `evidence` are one-line fields, because they are written into the patch's `#` comment header. Each attack path's `text` becomes a single bullet of a note. An embedded line break in any of these fields is folded to a space.

Her longer explanation belongs in the note fields, which are markdown body text rather than header lines. The `summary` should stay at one line covering the root cause and what the change does.